**My admin script needs basic details about our Claude organization itself, not its usage numbers. Is there an endpoint for that?**

Yes, the Admin API has one. On August 18, 2025, Anthropic added a new Admin API endpoint for retrieving organization information, documented in the Organization Info Admin API reference. That is the endpoint to look up when a script needs information about the organization. It is easy to confuse with the Usage and Cost API, which was released the same day for a different job: letting administrators programmatically monitor their organization's usage and cost data.